**Planning human work with Claude Sonnet 5.6**

A freelancer describes a website rebuild to Claude Sonnet 5.6 and wants to know how long the job will take her. Her prompt should request a timeline outright and make clear that she is the one doing the rebuild. Without that detail, the durations may describe the wrong worker, because Claude Sonnet 5.6's time estimates for an assigned task usually assume that the model performs it.